**Changing or adding folders in remote and WSL sessions**

Users of Claude Desktop's Code tab who work over SSH or in WSL gained new abilities on 2026-12-17 with v19.39161.1. They could reply when an MCP server asked them a question, and they could relocate a session to a different folder as long as it had no worktree. Relocating is done with Change folder… or by typing `/cd`. Adding a folder was an extra given to WSL sessions, through Add folder or `/add-dir`.